**Labeled work that still looks unassigned**

Two sessions look well organized: one carries a tag, and the other has a project. Usage from both can still turn up unattributed. The tagged session sits outside any project, and its tag doesn't supply one. In the other session, some usage took place with no project assigned at that moment. A Usage and Cost Analytics API report grouped by project and project tag, currently in beta, lists such usage in rows with no project ID.